**Bedrock > Model Access and regional availability**

Bedrock > Model Access is the AWS Console location for requesting access to Anthropic models on Amazon Bedrock. Its address for `us-west-2` is:

```text
https://console.aws.amazon.com/bedrock/home?region=us-west-2#/modelaccess
```

The set of Anthropic models on offer is not the same in every AWS region. For current details, AWS maintains documentation on model availability by region at `https://docs.aws.amazon.com/bedrock/latest/userguide/models-regions.html`.